Anthropic's Claude Code webinar series lists two learning goals that involve CLAUDE.md. The first is building a persistent, project-aware setup, which the series teaches with CLAUDE.md, smart prompting and structured workflows. The second is controlling Claude's behavior, which it teaches with CLAUDE.md together with Hooks.